**In my old HTTP code I slept two seconds and resent on any failure. Should I port that habit to the Rust SDK for the Claude API?**

Leave it behind. Anthropic's Rust SDK (the `anthropic` crate, in beta) retries failed requests itself, so a sleep-and-resend loop duplicates work that the library already does. Call `client.messages().create(&params).await` once and spend your code on deciding what to do with the result. If the call comes back as an `Err`, look at the `CallError` variant and, for API errors, at `kind()`, then log it, report it or pass it up. When any error should simply end the function, the `?` operator is enough:

```rust
let message = client.messages().create(&params).await?;
println!("{}", message.text());
```